`bucket_width=1h` or `bucket_width=1m` on the Claude Admin API's legacy usage report is how you read today's tokens. The report runs about 30 minutes behind, and a bucket shows up only once it has ended, so the hour in progress isn't visible with `1h`. A width of `1d` doesn't work for the current day, as it stops at the last UTC midnight.

```
GET /v1/organizations/usage_report/messages?bucket_width=1h
```